**Q: Two of my tools both mean roughly "escalate this." How do I write them so the difference is clear to Claude?**

State the exact trigger in each tool's description. The claims agent in the Claude Cookbook's Cost Optimization guide for the Claude API has two escalation tools, and each description names its own conditions:

```text
route_to_supervisor:
Send the claim up for the supervisor review or higher-authority approval the manual requires (fraud-indicator score in the 3-5 band; payment above your authority).

refer_to_siu:
File the mandatory referral to the fraud unit (SIU, form SIU-REF-1) when the manual requires it: fraud-indicator score of 6 or higher, or any Section 5.2 mandatory trigger.
```

The score ranges don't overlap: 3-5 belongs to the supervisor and 6 or higher belongs to the fraud unit. Both tools take identical parameters, `claim_id` and `reason`. "Section 5.2" refers to the fictional insurer's underwriting manual.